# Design note: exposing existing application code to Claude

**Context.** A TypeScript application that reviews structural reports needs a Claude agent able to consult building codes. The functions `lookup_building_code` and `search_building_code` are already in the codebase.

**Decision 1: tools are thin wrappers.** A tool is a function made available for Claude to call. In production it should front real application functions, not hardcoded sample values of the kind used in a weather demo. The two building code functions are therefore kept as they are, and each receives a brief tool definition with its own schema in Zod, the TypeScript library for declaring and validating data shapes. The intended outcome is a compliance review agent that names the specific building code section in every finding it produces.

**Decision 2: the SDK runs the loop.** The tool runner takes over the whole cycle of tool calls and tool results. It is offered in beta across the Claude SDKs, which cover TypeScript, Python, Ruby, C#, Go, Java and PHP. In TypeScript the recommended helper for defining tools is `betaZodTool()`, which needs Zod 3.25.0 or later.

**Alternatives.** The choice falls along a spectrum of delegation.

- *Manual loop.* The tool runner is optional, and the team could write the loop itself against `client.messages.create`, calling the same two functions. This delegates nothing and requires handwritten JSON schemas.
- *Tool runner.* The loop is delegated to the SDK while the team supplies the tool definitions. This is the selected option.
- *Managed agents.* At the far end, the whole agent is delegated to Anthropic.

**Caveat.** The tool runner is a beta feature, which is visible in the call name `client.beta.messages.toolRunner`.